**How to describe a proposed AI practice to policy-monitor**

The `policy-monitor` skill in the ai-governance-legal plugin (anthropics/claude-for-legal) has two modes. Sweep mode works from saved documents: AI Impact Assessments (AIAs), CONDITIONAL or APPROVED triage results, signed or approved vendor AI reviews, and use case registry updates. Direct query mode works from a description that the user supplies, so the description should answer what the skill tells Claude to extract.

1. Name the AI system or capability being introduced.
2. Say what it does, such as assisting, making automated decisions or generating content.
3. Identify whom it affects: employees, customers or third parties.
4. Give the vendor or model involved.
5. State whether a human reviews the result or the process is fully automated.
6. State whether affected parties are told that AI is involved.
7. Mention any data flowing to a vendor that would not be expected.

Pass the description as the argument, or omit it to run a sweep:

```
/ai-governance-legal:policy-monitor "We want to use AI to automatically flag expense reports for review"
/ai-governance-legal:policy-monitor
```

If the description is vague, Claude is instructed to ask a single clarifying question. The skill rules out a long intake on the ground that direct queries should be fast.

The list resembles what a sweep draws from a finished AIA. From each assessment Claude is to take the use case approved, the system description, the deployment mode, the conditions imposed, the parties affected, the vendor used and any disclosure owed to affected individuals. For AIAs the three deployment modes are assistive, augmentative and automated, which differs slightly from the assistive, automated-decision and content-generation wording used for direct queries.